The only infrastructure person at a small game studio has been asked to let Claude reach the studio's Grafana Cloud data. His first question is whether he will have to deploy and maintain another server to sit between the two.

According to its Claude marketplace listing, the Grafana Cloud plugin needs no such server. It works "through a single hosted MCP endpoint with no self-hosting required." MCP is the kind of connection the plugin uses to offer its tools to Claude, and here the endpoint is hosted, so the studio does not run it. One endpoint carries everything the plugin does: querying metrics, logs, traces, and profiles, investigating incidents, and acting on dashboards and alerts.

His remaining work concerns access. The studio needs a Grafana Cloud account, an administrator must accept the Grafana Assistant terms and conditions, and each user needs the Assistant Cloud MCP User role.